Midway through a migration, a library's reading-recommendation service still sends first attempts to Claude Platform on AWS, while its rewritten retry code already points at the Claude API. Whenever Claude refuses a request and the retry goes out, this 400 `invalid_request_error` comes back:

```text
fallback_credit_token: was issued on a different platform
```

The token belongs to fallback credit, a beta enabled with `fallback-credit-2026-07-01`. It allows a refused request to be retried on another model without paying to cache the conversation twice. Both platforms support the beta, but this error means the token came from a platform other than the one receiving the retry.

The library has two options. It can send the retry to the platform that the token came from, here Claude Platform on AWS, and keep the token. Or it can leave the retry on the Claude API and drop the token from the request.